**Q: Hi! First time using the earnings-reviewer plugin. How should web links look in the Word report it drafts? I usually just paste in the address.**

A pasted plain-text address would break the rules of the report template in the plugin's earnings-analysis skill, found in Anthropic's financial-services repository. All URLs in the Word report must be clickable hyperlinks, and plain text URLs aren't allowed. Each link is blue, underlined text that opens on Ctrl+Click, and its display text has to be meaningful rather than the raw URL. In the template's sample citations, for instance, links sit on words such as "earnings release" and "10-Q". Every source citation should have a clickable link where applicable.